**How to write the opening prompt for a learning diagnostic in Claude**

In a learning diagnostic, Claude Opus 5.5 questions you about a concept until it finds the misconception behind your confusion. These steps prepare the first message.

1. **Describe your starting point.** List what you already understand before anything else. The clearer you are about where your knowledge is solid, the faster Claude can locate where it fails. Put your effort here instead of searching for perfect phrasing. "I understand basic probability but I can't follow base rate arguments" gives Claude more to work with than "I don't understand statistics," because the misconception usually sits between what clicks and what doesn't.

2. **Name the exact step where you get lost.** For example: "When someone explains why a 99% accurate test doesn't mean a 99% chance you're sick, I lose the thread halfway through."

3. **Define a good explanation by what it would let you do.** One workable standard is "an explanation I could redo with different numbers on my own."

4. **Attach data if you want a personalized workbook.** The diagnostic itself runs on conversation and requires no files. For a workbook built from your own numbers, add a CSV or XLSX export. Opus 5.5 scans across the full dataset and bases the analysis on your actual figures.

5. **Consider Extended Thinking.** This optional feature gives Opus 5.5 room to reason step by step before it answers. Finding a hidden misconception takes careful reasoning about how your knowledge is structured, so the added depth makes the diagnosis more precise. Claude's thinking process is visible to you as it works.